A small wholesale bakery supplier is adapting the merchant agent from Claude for commerce, the open-source blueprint for commerce agents on Claude. The merchant agent supports the people running the store and reaches analytics, catalog, inventory, pricing, and campaign systems through its backend interface. This supplier has no marketing campaign system. The developer is about to search the codebase, delete related tool definitions, and trim sentences out of the prompt by hand.

The blueprint's configuration flags are there for this case. When you switch off a system you don't have with the flags, its tools and its prompt lines drop out. One configuration change thus affects both the tool list and the prompt.

Setting the flags is one step in adapting the reference by hand, alongside implementing the backend interface over your services and setting your brand name, assistant name, and voice.